**Q: The first outside counsel review I got from Claude Cowork doesn't read like our memos, and I'm nervous about raising a flagged entry that turns out to be fine. Any fixes?**

Two changes address those problems. For style, drop a prior partner-review memo into the working folder, the folder that holds your billing guidelines and budget tracker. Claude matches the memo's structure and tone. For confidence in the flags, add this to your prompt:

```
flag anything you're not confident about
```

That tells you which entries to verify against the invoice before you raise them with the firm's relationship partner.